The inventory-planner skill in Anthropic's small-business plugin writes vendor emails in the owner's voice, following the plugin's shared voice profile. If no profile exists yet, it has Claude ask for three emails the owner has already sent a supplier. An owner who would rather not share them gets a plain, neutral email, and Claude says it is not in their voice. The skill's rule is: "Never invent a personality for someone's vendor relationship."